**The agreed scope of a hillclimb**

Scope, in `/claude-api hillclimb`, is the user's recorded answer about which parts of a Claude app get edited each round of eval iteration. The options include the system prompt, a specific skill or instruction file the agent reads, tool descriptions, the model or API parameters (`effort`, `thinking`, `max_tokens`), the agent loop or harness code, or whatever moves the target. Scope is paired with an off-limits list. That list is a hard constraint, so its items stay untouched even when changing them looks helpful.